Before repairing a shell configuration file that refuses your Claude Code PATH change, find out which user owns it. A long listing gives the answer in its third field. For a Bash user whose error named `.bashrc`, the command is:

```bash
ls -l ~/.bashrc
```

A Zsh user runs `ls -l ~/.zshrc` instead. This check is the first step when adding `~/.local/bin` to PATH fails because the file isn't writable by you, a failure that Bash reports as `bash: /home/you/.bashrc: Permission denied` and Zsh reports as `zsh: permission denied: /Users/you/.zshrc`.